**The four `Beta` type names of an async tools loop, in Python and TypeScript**

`BetaToolUnionParam`, `BetaMessageParam`, `BetaToolResultBlockParam` and `BetaContentBlock` are the Claude Python SDK types for an async tools loop that calls `client.beta.messages.create`. They apply only when a beta feature is in use, as async tools alone aren't beta.

```python
from anthropic.types.beta import BetaContentBlock, BetaMessageParam, BetaToolResultBlockParam, BetaToolUnionParam
```

TypeScript has matching names: `Anthropic.Beta.BetaToolUnion`, `Anthropic.Beta.BetaMessageParam`, `Anthropic.Beta.BetaToolResultBlockParam` and `Anthropic.Beta.BetaContentBlock`. The tool union ends in `Param` in Python and doesn't in TypeScript.